**Q: Shared Linux server. Claude Code exits with "Temp directory /tmp/claude-501 is owned by uid 502, expected 501." It isn't my directory, so how do I get going?**

Point Claude Code somewhere else. On macOS and Linux, it refuses a temp directory owned by a uid (user ID) other than the expected one, because another user may have pre-created it. Set the `CLAUDE_CODE_TMPDIR` environment variable to a directory you control, start Claude Code again, and leave the refused path alone. Claude Code creates its `claude-<uid>` directory under that override location.

The message also offers asking an administrator to remove the entry. Setting `CLAUDE_CODE_TMPDIR` is a fix for the other temp-directory failures too: `could not be created`, `is not a directory` and `is not readable`.